Staff at a logistics firm keep mixing up a dozen internal connectors, so the Windows administrator wants each one to show its team's logo. The design group has sent large, high-resolution artwork.

Claude Desktop on 3P has a string field for this, `icon`, on each entry of `managedMcpServers`, the list of MCP servers that administrators manage. The value is a PNG or JPEG image encoded as a base64 `data:` URI, and it can be at most 4,096 characters long. A PNG of 48 by 48 pixels or smaller works well, so the administrator shrinks each logo before encoding it.

Size matters beyond the single field. Windows Group Policy holds the whole `managedMcpServers` list in one value of at most 65,535 characters, and every icon uses part of that space. Twelve icons at the full 4,096 characters would take 49,152 of them.